A stretch with no new content right after a URL has streamed is expected when Claude reads a page during a streamed Messages API response. The pause lasts while the content is being retrieved, and it does not mark the end of the reply. What ends the wait is a `content_block_start` event for a fresh block, and Claude resumes its answer after that block. The block's type is `web_fetch_tool_result`, produced by the web fetch tool, whose events travel alongside ordinary text events.